SEP-1046, a Model Context Protocol (MCP) proposal created on 2025-07-23, intentionally constrained the OAuth client credentials flow, meant for machine-to-machine authorization without an end user, to two options. One was JWT Assertions as per RFC 7523, marked RECOMMENDED. The other was client secrets sent via HTTP Basic authentication. The stated reasons for allowing only these two were to maximize interoperability and to minimize SDK complexity. Since SEP-1046 is a Final historical record, the current MCP specification and its changelog govern present requirements.